**401 "invalid or revoked admin API key" on a tenant usage key. Claude for Government. Fix?**

Check the key first, and create a new one if that doesn't solve it. A tenant usage key is the beta key that reads usage and estimated cost across organizations through the Analytics API, and it is sent in the `x-api-key` header, so confirm that the value there is the key you stored. To make a new key, go to **Settings > Admin API keys** in the tenant admin portal, select **Usage and cost reports** under **This key can read**, enter a name, and click **Create key**. Copy it somewhere safe before you click **Done**, because the full key is shown only once.